A university IT helpdesk has an agent that reads student tickets and uses a shell, with a credential, to check account status. It also browses the web for fixes and updates records. A reviewer flags the design: anyone can write a ticket or a webpage, and that text can tell the agent to use the tools it holds.

For Claude Managed Agents (beta), each pairing has its own fix.

When an agent reads tickets, emails or uploads and has `bash` with a credential, replace `bash` with a custom tool that does one thing, such as returning an account's status. Your application runs custom tools. If `bash` must stay, set its permission policy to `always_ask` so that each call is approved.

When an agent reads webpages or search results and can write files or change records, turn off `web_fetch` and `web_search`, or limit them to sites you operate or trust.